**I've got a client's branded template and need new slides that match it. How do I get Claude for PowerPoint to use it?**

Load the template first, then ask. With the client or corporate template already open in PowerPoint, describe the slides you want to the Claude for PowerPoint add-in. Claude reads the template, takes the correct layouts, fonts, and colors from its slide master, and respects the template's formatting rules as it generates slides.

You can name a specific layout in the request, as in "Add an executive summary slide using the one-column content layout." A request can also cover several slides: "Create a market sizing section, 3 slides covering TAM, SAM, SOM with supporting visuals."